Priya freelances as a translator and also works part-time at an agency. With her personal Max account, she asks questions and hands over longer jobs in one conversation, even from her phone. With the agency's Team account, she still picks between two modes first, and she wonders why.

What she has on her own account is the unified Claude experience, in which chat and Claude Cowork share a single conversation. It is available on Pro, Max, and Ultra plans on web, desktop, and mobile, with no settings to enable, although accounts on the same plan can differ. On Team and Enterprise plans, it is available only where **Chat and Cowork unified** is turned on.

For the agency account, Priya should ask an Owner of the organization whether **Chat and Cowork unified** is turned on for her.